Priya runs a small bakery supply business and has never seen software built from start to finish. She wants to know whether any talk shows a whole app being made and put online in one sitting, so she can understand what her contractor does.

The Code with Claude session "Building with Claude on Google Cloud" was billed as that kind of demonstration: "A live build from zero to deployed in thirty minutes." The project was a feedback app spanning five roles and the full software lifecycle, meaning every stage of making the software. It suits her question because the build was to begin with nothing and end with a deployed app, which attendees were told they could test at the end of the session. Priya can open the session's page on claude.com and select its "Watch recording" link.